# Questions and answers: access controls in Claude Desktop managed configuration

**Does leaving `coworkEgressAllowedHosts` unset block the network for shell commands?**
Not in every case. Claude Desktop v4.16336.0 (2026-11-03) changed this for devices whose only configuration is a local file, including a file that a script copied. There, the unset key stopped keeping the Code tab's shell commands off the network, except when `blockReadsOutsideWorkingDirectories` is on. Setting an empty list still allows no host, for shell commands where Claude Code's sandbox runs. The change left Cowork and Chat as they were.

**Can the SSH client on Windows live in the user's own folder?**
Since v4.4212.0 (2026-10-29), `sshClientPath` may start with `%LOCALAPPDATA%\`, the signed-in user's local app data folder. SSH sessions connect only if machine-wide policy (HKLM) itself sets the value as a plain string (REG_SZ), an administrator sets `sshTransport: system-openssh`, and Claude is not running with administrator rights. Any configuration server in use must repeat both this value and `sshTransport`, or the device's values go unused.

**What is the risk of that path?**
The user is able to replace a program in that folder. With such a value, that user can get around both `sshClientPath` and `sshHostAllowlist`, and the program can see SSH passwords.

**Is choosing `3p` in Setup enough to remove Claude.ai sign-in everywhere?**
No. Setup in v4.16336.0 offered only `deploymentMode`, and earlier versions read only `disableDeploymentModeChooser`, so they still offer Claude.ai sign-in with such a profile. Until all devices are updated, the profile should also set `disableDeploymentModeChooser` to `true`.